A data scientist runs Claude Code through Amazon Bedrock on a new laptop. His AWS region is already written in his AWS configuration files, and he has not exported a region variable in his shell. He wants to know whether Claude Code will find the region anyway, and how to confirm which value it picked up.

Claude Code 2.1.172 changed the lookup. When the `AWS_REGION` environment variable isn't set, the Amazon Bedrock integration reads the AWS region from the `~/.aws` config files. This matches AWS SDK precedence. The condition matters: the config files are read in the case where `AWS_REGION` is absent. To check the outcome, he runs this command inside Claude Code:

```
/status
```

Its output shows where the region came from.